With launch set for Friday, Fatima counts the open items in her Claude for Government deployment. One concerns connecting the agency's user directory, and the directory team says it has no time this week. She needs to know whether that item is mandatory.

The item is **Set up SCIM provisioning**, one of the tenant-level checks on the Readiness page at **Settings > Readiness** in the tenant admin portal. When it is unfinished, it means that no directory is connected. Connecting one is optional, so Fatima can leave it open and spend the week on the required steps.

If the agency later decides to connect its directory, the job belongs to the tenant administrator. Fatima would do it under **SCIM provisioning** in the tenant admin portal.